A web developer inherits a Claude model that a former teammate finetuned on Amazon Bedrock and hosted with Provisioned Throughput, the hosting that a finetuned model requires. She wants to send it a question from Python and print only the answer. The Claude Cookbook's August 2024 tutorial on finetuning Claude 3 Haiku does this with `invoke_model` on the `boto3` `bedrock-runtime` client, giving the Provisioned Throughput ARN as `modelId`:

```python
import json
import boto3

bedrock_runtime = boto3.client(service_name="bedrock-runtime")
provisioned_throughput_arn = "YOUR_PROVISIONED_THROUGHPUT_ARN"

response = bedrock_runtime.invoke_model(modelId=provisioned_throughput_arn, body=body)
reply = json.loads(response["body"].read().decode("utf-8"))
print(reply["content"][0]["text"])
```

The `body` variable is a JSON string holding `anthropic_version`, `max_tokens`, `system` and `messages`. The response's `body` is read, decoded as UTF-8 and parsed as JSON, and the reply text is the `text` of the first item in `content`.